**How to correct a Claude Tag thread's setup: restart, add a repository, or start over**

Some problems in Claude Tag, Claude's presence in Slack, come from how a thread began. Two can be repaired inside the thread, and one calls for a new thread.

**Refresh stale configuration**

1. Check the pattern: a thread created a while ago fails identically on each retry, while new threads work. The skills, plugins and custom instructions in a thread are the ones it started with, so after weeks they can be out of step with your organization's setup, and retrying there usually fails again.
2. Send `@Claude !restart` in that thread. The stuck session is archived, and a fresh one starts with the organization's current configuration and still reads the thread.
3. As an alternative, restate the request in a new thread and paste a link to the old one for context.

**Bring in another repository**

1. Ask Claude in the thread, for example "add acme/data-pipeline".
2. Select the **Confirm** button that Claude posts.
3. Read the reply. If this channel isn't allowed to use the repository, you learn that from Claude after confirming.

**Move off the wrong repository**

1. Recognize the cause: the request named no repository, so Claude picked one from the channel's grants, the repositories granted to that channel.
2. Start a new thread and put the right name in the first message, such as "in `acme/data-pipeline`, fix the failing import."
3. Name the repository up front in later requests too, which prevents the wrong pick.